**Transport and protocol version for serving skills to Claude**

Two transports can carry skills from an MCP server to Claude: Streamable HTTP, and stdio when the client is Claude Code. A server that already supports earlier revisions of the Model Context Protocol should go on responding to `initialize` for them after it adds skills. On either transport, the protocol version that Skills over MCP calls for is revision 2026-07-28.